**`prev_page`: the backward cursor for session listings**

`prev_page` is a response field of `GET /v1/sessions` in Claude Managed Agents (beta) that points to the page before the current one. Using it needs no special parameter: its value goes into `page`, the same query parameter that accepts the forward cursor `next_page`. On the first page of a listing there is nothing earlier to return to, and `prev_page` is `null`.